**Q: What does the Eulerian connection for Claude offer for cookie consent settings? Can it tell me anything about a vendor?**

A: Cookie consent has its own area in the Eulerian Marketing Platform MCP, the integration that connects Claude directly to a Eulerian Technologies account. The Claude marketplace listing calls this area Consent & Cookie Management (CMP). Within it, Claude can configure three things: cookie consent rules, TCF v2 vendors and consent categories. For your second question, Claude can query the Cookiepedia database, which the listing names as the place to get vendor and tool information. CMP work therefore includes both configuring consent settings and looking up vendors or tools.